**Can one Claude Managed Agents agent have both the built-in bash tools and a tool I implement myself, or is it either/or?**

It can have both. Put the prebuilt toolset entry and a `custom` tool entry in the same `tools` list. A custom entry has a name, a description and an `input_schema`. In Python:

```python
agent = client.beta.agents.create(
    name="release-notes-helper",
    description="Looks up a package version and reports on it.",
    model="claude-sonnet-5-5",
    system="You are concise. Use tools when they help. Reply in two sentences or fewer.",
    tools=[
        {"type": "agent_toolset_20260401"},
        {
            "type": "custom",
            "name": "get_latest_version",
            "description": "Return the latest released version of a package on the internal registry.",
            "input_schema": {
                "type": "object",
                "properties": {"package": {"type": "string"}},
                "required": ["package"],
            },
        },
    ],
    betas=BETAS,
)
print(agent.id, agent.version)
```

`BETAS` is the beta list your code passes on these beta calls. The returned agent has an `id`, which you use when creating sessions, and a `version`.